Pact consumer coverage can be run in the Swagger Contract Testing plugin without depending on one particular code-analysis tool. Plain Read/Grep/Glob is one option, and any available code-intelligence or knowledge-graph tool is the other, for example Aider repo-map, graphify, repowise, codebase-memory-mcp or ripwire. The agent that works this way in the Claude marketplace plugin is pact-coverage, which has the same name as one of the plugin's skills.